Before a warehouse dashboard goes live, Amara reviews a colleague's prototype and finds `eval()` running text that Claude produced. The colleague had copied it from the Claude Cookbook calculator recipe (April 3, 2024), which gives Claude a custom calculator tool through the Claude API's Python SDK.

The core of the recipe's `calculate(expression)` function is:

```python
expression = re.sub(r"[^0-9+\-*/().]", "", expression)
result = eval(expression)
return str(result)
```

The regular expression removes everything except digits, the operators `+ - * /`, parentheses and periods. What remains is evaluated and returned as a string.

Amara is right to stop the release. The recipe itself calls `eval` on the model's expression bad practice and uses it for demonstration only. For production, it recommends something safer, such as `ast.literal_eval` or a math parser.